**Beta headers for mid-conversation tool changes**

`inline-tools-2026-09-15` and `mid-conversation-tool-changes-2026-07-01` are the two beta headers that enable mid-conversation tool changes, the Claude feature for adding and removing tools between turns on supported models such as Claude Opus 5.6 (not Claude Sonnet 5). The first accepts tools by value, meaning a full definition, or by reference, meaning the name of a tool already declared in `tools[]`. The second works by reference only, and it is the only one available on Bedrock Mantle and Vertex.